A language-tutoring app starts lessons in three ways. Ordinary lessons should use the newest tutor setup, exam practice must use one approved setup, and staff sometimes want a one-off trial with a tweak. The developer assumed this meant three copies of the tutor.

One agent is enough in Claude Managed Agents, where an agent is a versioned configuration and a session is one interaction with it. The `agent` parameter of `client.beta.sessions.create()` in the Python SDK accepts three forms:

```python
# 1. String ID: latest version
agent = agent_id

# 2. Pinned to an explicit version
agent = {"type": "agent", "id": agent_id, "version": 3}

# 3. Configuration replaced for this single session
agent = {"type": "agent_with_overrides", "id": agent_id, "system": None}

session = client.beta.sessions.create(agent=agent, environment_id=environment_id)
```

Ordinary lessons take the string, exam practice takes the pinned object, and trials take `agent_with_overrides`, which neither modifies the agent nor creates a version.